Uncommitted changes and unpushed commits in a public repository stopped reaching Claude in the cloud as of 2027-01-05, because the starting point became the contents of GitHub. Pushing the needed work first makes it available there. The feature affected was Continue in cloud, changed in Claude Desktop v20.24353.0.